**Signing in again doesn't bring the missing permission**

Sofia maintains her team's Claude Code setup and pinned a list of permissions for a remote MCP server with `oauth.scopes`. A teammate hits `needs additional permissions (scope: "<scope>")`, authenticates again from `/mcp`, and the same tool call is still refused.

Her setting decides what gets requested. After a server refuses a call with HTTP 403 `insufficient_scope`, the scopes (token permissions) that Claude Code asks for depend on the server's configuration:

* With `oauth.scopes` or `authServerMetadataUrl` set for the server, Claude Code requests that setting's scopes.
* With neither set, Claude Code requests the scope the server named.

If Sofia's pinned list lacks the scope in the message, re-authenticating requests the same list again. She can add the missing scope to `oauth.scopes`, and the teammate then runs `/mcp`, selects the server, and authenticates again.